An engineering director is filling in a vendor-risk spreadsheet for the Model Context Protocol (MCP). One column asks who can take a capability out of the standard and whether anyone can overrule them.

SEP-2596, MCP's Specification Feature Lifecycle and Deprecation Policy (created 2026-04-17), supplies the entry. The Core Maintainers hold four decisions, each taken under the governance decision process. They approve a deprecation SEP, the proposal that marks a feature for retirement. They approve an extension or restoration SEP, which lengthens the timeline or returns the feature to Active. They approve expedited removal, which shortens the window for an active security risk. They also decide the removal itself during release preparation.

For the overrule column, the answer is the Lead Maintainers, who retain veto authority over each of these approvals, as with all Core Maintainer decisions.